Managing Claude Tag bundles from your own systems takes three headers on each call: the key, the version and the beta flag. A call that carries a JSON body needs a fourth, the content type:

```
x-api-key: $ANTHROPIC_API_KEY
anthropic-version: 2026-10-21
anthropic-beta: experimental-claude-tag-2026-10-21
content-type: application/json
```

Leaving out the beta flag produces a `404` on any endpoint. Short paths such as `/bundles` are appended to the Claude Tag API's base, `https://api.anthropic.com/v1/organizations/claude_tag`. The API is open to Claude Enterprise organizations while in beta.